Working on a household budgeting app for iOS 27, a developer hits three questions in one afternoon: how to define a type that the model fills in, how to read back the conversation history, and what a request looks like when it reaches the team's proxy. The app uses Claude for Foundation Models, the beta Swift package that plugs Claude into Apple's Foundation Models framework.

The first two answers belong to Apple. `LanguageModelSession`, `@Generable`, `Transcript` and `Tool` are part of the Foundation Models framework surface, documented at https://developer.apple.com/documentation/foundationmodels. `@Generable` covers the typed result, and `Transcript` covers the history.

The third answer belongs to Anthropic. A proxy used with `.proxied` receives standard Messages API requests, and the Claude API reference describes that underlying API. The package's own source and runnable example are at https://github.com/anthropics/ClaudeForFoundationModels.